**`Message` in the Rust MCP client**

`Message` represents one conversation turn in `mcp-client-rust`, the Rust tutorial client for the Model Context Protocol (MCP), which sends requests to `claude-haiku-5-5` through the Messages API. Its `content` field stores the turn's blocks as raw `serde_json::Value`s on purpose. An assistant turn is fed back on the following request, and the blocks have to return unchanged, including any thinking block and its `signature`. A narrower typed struct would drop whatever it does not model.

```rust
#[derive(Serialize, Clone)]
struct Message {
    role: &'static str,
    content: Vec<Value>,
}
```